**Where do I click to turn on the assignment requirement for the remote Microsoft 365 connector? And do I only assign the people who send mail or edit files?**

Assign everyone who uses the connector, not only those who write. For the Anthropic-hosted connector used by Claude Desktop on 3P, the steps are:

1. In the Microsoft Entra admin center, go to **Enterprise applications** and open **M365 MCP Server for Claude**.
2. Under **Users and groups**, add every user or group that uses the connector in Claude Desktop or claude.ai, including people who only read.
3. Go to **Properties** and set **Assignment required?** to **Yes**.

Complete step 2 before step 3, because Entra issues a token for the app only to assigned users. A read-only user left off the list can't get one.